**Getting instructions and data access to a team in one bundle**

Reconciling a cash account with Claude takes two ingredients: step-by-step instructions for matching the GL to the bank, and access to the trial balance and transactions. The instructions come from a skill, and the data comes through a connector. With both in place, Claude runs the comparison, flags discrepancies and writes the workpaper back. The installable bundle that carries skills and connectors together, to chosen teams or to everyone in the organization, is a plugin.